**Q: Which storage service and region for the Enterprise Frontier Safeguards bucket? Also, our AWS org restricts outside accounts.**

On Claude Platform on AWS, Enterprise Frontier Safeguards (EFS, in beta) uses an Amazon S3 bucket. It has to be in one of the supported AWS regions, and Anthropic's recommendation is `us-east-1`. Settle the cloud account and the region before you begin setup. The bucket's region is a separate choice from the workspace's **AWS region**, where the recommendation is `us-east-2`.

The restriction matters because Anthropic reads and writes the bucket. If your AWS organization blocks outside accounts through resource control policies (RCPs), you need an exception for Anthropic's AWS account. Ask for it early.